**Q: I told Claude for Manufacturing to "take this all the way to a quote" and got drafted questions with no price. Did it misunderstand me?**

That result matches the instructions in the `rfq-to-quote` skill. It tells Claude not to draft a customer-facing quote, meaning no price, lead time or terms, in the same pass as the questions the quote depends on, even when given that exact request. The skill's reason: "A quote built on an open question prices a guess, and once it exists it gets sent."

You can still choose to quote with those questions as exclusions. That is the estimator's call at Gate 2, the bid/no-bid confirmation, made after seeing the questions. It is not a default.